`decision-memo.md`, a reference file of the trade-study-report skill in Claude for Manufacturing, warns against mixing disqualified options into the scored ranking of a trade study. A disqualified option is one that violates a hard requirement. The file calls the mix-up a common error that fails in "a specific, dangerous way." If the option scores well enough on every other criterion, its weighted total can still come out on top. A reviewer who skims the ranking then sees a winner, when the design is one that legally cannot ship.